A contributor writing a long-running helper has read that client libraries shouldn't reject a response they could hand to the user. She is puzzled that the Rust library checks replies, and she wonders whether her helper should check too.

The CLAUDE.md guide of the Anthropic SDK for Rust (repository anthropic-sdk-rust) explains the difference. A reply is checked when it is read, since a plain field can't say that nothing came. For the generated types, this takes the place of the shared rule against rejecting a response. Helpers, the hand-written public code built on the generated client, add no checks of their own, and a long-running one like hers reads leniently.

The same rule covers a later change to the spec: a field that the spec makes required on an already released type goes in `kept_optional`.